**Three teams at my company build on Claude Managed Agents under one organization. Does each team get its own request allowance?**

The endpoint limits for Claude Managed Agents are set for each organization, so all three teams draw on the same two allowances. Create endpoints, such as those for agents, sessions, and environments, allow 300 requests per minute. Read endpoints, such as retrieve, list, and stream, allow 1,200 requests per minute. If one team creates 250 sessions in a minute, 50 create requests remain for the other two in that minute's budget. Both limits are separate from the Messages API rate limits, so track them independently when you plan capacity.